A bank's head of consumer products keeps losing younger customers to app-based rivals whose transfers arrive at once. She asks why her own institution, which moves enormous sums reliably, cannot match them.

Anthropic's Code Modernization Playbook traces the gap to legacy systems. It says many banks continue to rely on massive codebases processing trillions in daily transactions, yet these systems struggle to support the real-time processing that modern customers have come to expect. According to the playbook, such architectures can limit a bank's ability to offer three things: instant payments, real-time fraud detection and personalized services. Digital-native competitors provide these as standard features. The playbook treats financial services as an illustration of the acute challenges that legacy constraints impose.